Getting one cited answer that draws on a pre-fetched page and on a tool lookup can take a single Claude Messages API request, if the earlier turns are written out by hand. The three turns below (question with a `search_result`, assistant lead-in plus `tool_use`, then a `tool_result` holding a second `search_result`) give `claude-opus-5-6` both sources. Pass them as `messages` to `client.messages.create` in the Python SDK, with the `search_knowledge_base` tool defined in `tools`.

```json
[
  {"role": "user", "content": [
    {"type": "search_result", "source": "https://docs.company.com/overview", "title": "Product Overview",
     "content": [{"type": "text", "text": "Acme Dashboard supports real-time alerting."}],
     "citations": {"enabled": true}},
    {"type": "text", "text": "Which plans offer Acme Dashboard, and what does it do?"}
  ]},
  {"role": "assistant", "content": [
    {"type": "text", "text": "Let me check the pricing information."},
    {"type": "tool_use", "id": "toolu_01A09q90qw90lq917835lq9", "name": "search_knowledge_base",
     "input": {"query": "Acme Dashboard pricing plans"}}
  ]},
  {"role": "user", "content": [
    {"type": "tool_result", "tool_use_id": "toolu_01A09q90qw90lq917835lq9", "content": [
      {"type": "search_result", "source": "https://docs.company.com/pricing", "title": "Pricing Plans",
       "content": [{"type": "text", "text": "Acme Dashboard is on the Starter and Enterprise plans."}],
       "citations": {"enabled": true}}
    ]}
  ]}
]
```